Priya runs inside sales for a hydraulics parts supplier. A customer sends a manifold drawing with the revision box blank and adds in the email, "engineering may change the port thread." She is unsure whether either detail needs raising before a price goes out.

Both do, under the customer-inquiry-intake skill in the Claude for Manufacturing plugin. Two drawing facts always go into its missing register, the list of things a request never stated. The first is a drawing, or a part, with no revision stated: a quote must say which revision it is priced to, and nobody can say that yet. The second is a change the customer mentions as pending. It is a risk to the revision being quoted, and it is recorded with the customer's own words as its source. Both become questions in the email drafted for the customer in Step 5.